A data engineer at a shipping company, Greta has been told to deliver one large management workbook that covers profit and loss, the balance sheet and performance indicators. She was about to request it all from Claude in a single call.

For complex dashboards built with Claude's Excel Skill (`xlsx`, beta Skills API), the Claude Cookbook notebook "Claude Skills for financial applications" (October 15, 2025) advises three steps:

1. Create multiple focused files instead of one complex file, for example `financial_pnl.xlsx`, `balance_sheet.xlsx` and `kpi_dashboard.xlsx`.
2. Use the pipeline pattern, which means creating and enhancing files sequentially.
3. Combine the files programmatically with pandas or openpyxl if needed.

The advice reflects the authors' testing, and the notebook itself uses the Anthropic Python SDK with `claude-sonnet-5-5`. Greta sends three Skills requests one after another, and because management still wants a single workbook, she merges the results in Python with openpyxl.